To keep requests small, a trivia-night hosting app sends Claude only the most recent handful of turns, cut from the end of its stored chat. Depending on where the cut lands, the shortened list sometimes opens with one of Claude's own replies.

That breaks a rule of the Claude API: the first entry in the `messages` array must have the role `user`. A list that begins with an `assistant` turn does not satisfy it. Code written with the TypeScript SDK (`@anthropic-ai/sdk`) should therefore make sure that whatever it sends starts on a user turn:

```typescript
const messages: Anthropic.MessageParam[] = [
  { role: "user", content: "Start the geography round." }, // first entry: user
  { role: "assistant", content: "Question one: which river runs through Cairo?" },
  { role: "user", content: "The Nile." },
];
```

Trimming also has a cost. The API is stateless, so unless a message thread is used, the full history is what should go with each request.